**Q: Does Claude's usage report lump all input tokens into one number? I need cached and uncached counts apart, and I'm puzzled that `workspace_id` is always `null`.**

They're separate. In the Usage and Cost Analytics API (beta), a row from `GET /v1/organizations/analytics/usage` has `starting_at`, `ending_at`, `group` and `usage`, and `usage` looks like this:

```json
{
  "uncached_input_tokens": 1284500,
  "cache_creation": {
    "ephemeral_1h_input_tokens": 0,
    "ephemeral_5m_input_tokens": 215300
  },
  "cache_read_input_tokens": 3200000,
  "output_tokens": 891000,
  "total_tokens": 5590800,
  "server_tool_use": {
    "web_search_requests": 12
  },
  "requests": 4210
}
```

As for the `null`: `group` lists every dimension, including `model`, `workspace_id`, `api_key_id`, `service_tier`, `actor`, `agent_id` and `session_id`, and each one stays `null` until you group by it. Even a grouped dimension is `null` on a row that has no value for it.